A choir's volunteer secretary is planning an animated emoji of bouncing musical notes for the group's Slack. His draft runs five seconds, and he is unsure how smooth and how colorful it can be without the file growing large.

Anthropic's slack-gif-creator skill, from the anthropics/skills repository, lists three parameters for Slack GIFs. The frame rate, in frames per second (FPS), should be 10-30, and a lower rate gives a smaller file. The number of colors should be 48-128, and fewer colors also give a smaller file. For emoji GIFs, the duration should stay under 3 seconds.

His five-second draft is too long for an emoji and needs cutting below 3 seconds. The bottom of each range keeps the file smallest, and these are the values in the skill's own example:

```python
builder = GIFBuilder(width=128, height=128, fps=10)
# add frames here
builder.save('output.gif', num_colors=48, optimize_for_emoji=True)
```